**Resumed sessions in Claude Code: variables, restrictions and providers**

`claude --resume` and `--continue` follow the model priority order instead of restoring the saved model in cases that include these:

- You set an alias variable such as `ANTHROPIC_DEFAULT_OPUS_MODEL`, or `ANTHROPIC_DEFAULT_MODEL` under the conditions where that variable applies.
- The saved model has been retired, or the administrator's `availableModels` allowlist excludes it.
- The provider uses provider-specific deployment IDs rather than Anthropic model IDs, as Amazon Bedrock, Google Cloud's Agent Platform and Microsoft Foundry do.